**A background job's log disappears after the run**

Marta runs a nightly script that has Claude start a long data export as a background task. When everything has finished, a second step opens the file holding the task's output and emails it to her team. After an upgrade, that second step found nothing on disk.

Her script uses the Claude Agent SDK for TypeScript with the option `persistSession: false`. Version 0.3.354 changed that setting so that a background task's `output_file`, the file where its output is written, is removed when the Claude Code process exits normally.

The fix is a matter of order. Marta's app has to read `output_file` before the session ends, keep the contents or copy them somewhere of its own, and send the email from that copy. Reading the file after a normal exit is too late from 0.3.354 on.